To get a reordered list of the most relevant documents from an existing hybrid retriever, a developer leaves the search itself alone and extends what follows it. The vector and BM25 searches run first, and their results are merged in the usual way. That merged set then goes to Claude along with a prompt asking for the best documents in order, and Claude's reply supplies the new ordering. Claude Academy's Vertex AI course calls this four-step sequence (search, merge, send, receive) re-ranking.